**Telling work and personal account folders apart**

To work out whether a folder of Claude Office add-in data on a Windows PC belongs to a personal Microsoft account or to a work or school account, look at how its GUID ends. Personal accounts carry `_LiveId`, and work or school accounts carry `_ADAL`. These folders exist because Windows storage for the add-in is keyed by the Office account that is signed in. According to the claude-for-msft-365-install plugin's export-data guide, the GUID fills the `<account>` position in this path:

```
%LOCALAPPDATA%\Microsoft\Office\16.0\Wef\webview2\<account>\2\[n]\EBWebView\
```